**Q: Slide worker spans in Claude for PowerPoint traces: long durations, and some say `blocked`. How should I read these?**

Slide workers run when Claude, under a Claude account sign-in, builds several slides at once with `delegate_slides`. Their tool calls appear as `agent.tool_execution` spans in your custom OpenTelemetry collector.

A span's duration includes any wait behind the worker's earlier edits and checks of the same slide, so it can be longer than the tool's own work. The span has no `tool_run` event. When the call succeeds, `tool.output` holds the text that the worker received, without pictures.

For refused calls, `tool.error_type` gives the reason. `blocked` means the call named another slide, and `unknown_tool` means it named a tool outside the worker's set.